**First day with the Compliance API. Which request returns the keys that sign our Access Transparency log, and what comes back?**

Use a Compliance Access Key with the `read:compliance_activities` scope:

```bash
curl --fail-with-body -sS \
  "https://api.anthropic.com/v1/compliance/transparency_log/keys" \
  -H "x-api-key: $ANTHROPIC_COMPLIANCE_ACCESS_KEY" \
  -H "anthropic-version: 2026-10-21"
```

The JSON object has `type`, always `transparency_log_keys`, an informational `origin`, and the `log_keys` array. Every entry in that array carries five fields: `verifier_key` in the form `<origin>+<key_hash>+<base64 key>`, `key_hash`, `fingerprint`, `algorithm`, and `public_key`, which is a base64 DER `SubjectPublicKeyInfo`. A parent-organization key must also pass the `organization_id` query parameter to name one child organization. The transparency log is in beta, so its endpoints and response shapes can change.